A CLAUDE.md file and a self-written skill, both committed to git, are what engineers take away for use in their own repository, ready to drop in "Monday morning." Attendees produce these two pieces of tooling, offered in place of notes, during the Virtual Claude Code Workshop that Anthropic runs with Tenex.